**Six steps for a browser toolset driver**

A driver is the code you supply to operate the browser for the beta browser toolset in Anthropic's Python and TypeScript SDKs. Unless it drives a throwaway browser, first:

1. Write a URL policy refusing each `navigate` URL the task doesn't need.
2. Intercept requests in the driver and apply the same rules.
3. Add egress policy on the container, so the network blocks what the driver can't see.
4. Confine uploads and downloads, or leave uploads off.
5. Gate consequential members (the toolset's actions) with `confirm`.
6. Give each session a dedicated container or VM as browser host.